**Q: How do I tell Claude "you have two search calls left" after a tool runs, without that note lingering for the rest of the chat?**

Send it as a turn-scoped system message, appended after the `tool_result` message it applies to:

```json
{"role": "system", "clear_at": "next_user_message", "content": "Two search calls remain."}
```

On the Claude API this needs the beta `mid-conversation-system-clear-at-2026-08-21`. It suits models with preserved thinking, such as Claude Fable 5.2, where each `thinking` block is checked against the conversation before it. Appending the note changes nothing already sent, whereas injecting a note and stripping it later counts as an edit, so leave every sent copy in the history. Sonnet 5.5 has an exception: don't send such a reminder, in any form, after every tool result.